**`events/poll` and subscriptions (MCP Events extension)**

`events/poll` is the request/response delivery method of the Model Context Protocol (MCP) Events extension, as accepted in SEP-3415 (Final, created 2026-10-05). A subscription is an event type name plus its arguments, such as `email.received` filtered by sender. Each `events/poll` request carries exactly one subscription. A client that watches several things therefore runs one poll loop per subscription. The client SDK makes these calls as a protocol-level operation, not as an LLM tool call.